The quick reference table of Zoom Video SDK for Web events in the Zoom plugin for Claude has rows for Chat, Recording and Transcription. Chat lists `chat-on-message`, `chat-privilege-change` and the pattern `chat-file-*-progress`, which matches `chat-file-upload-progress` and `chat-file-download-progress`. Recording lists `recording-change` and `individual-recording-change`. Transcription lists `caption-message`, `caption-status` and `caption-enable`. Each event is subscribed to with `client.on`:

```javascript
client.on('chat-on-message', (payload) => { /* handle */ });
```